**Worked example: confirming a commission-checking task with `build-agent`**

"Capturing the Task", a reference file of the `build-agent` skill in Anthropic's Small Business plugin, shows how Claude should confirm a task that an owner has just walked through in conversation. The confirmation happens in one pass rather than many. The file's illustration concerns carrier commissions:

```
Here's what I think this is:

  1. Pull the carrier commission file from the monthly email
  2. Match each line against what's booked in the CRM
  3. Flag anything off by more than USD 5
  4. Draft a chase email per discrepancy, one per carrier
  5. You review and send

Rules I picked up: skip anything under USD 50. Anything over USD 500 you want to
look at yourself before it's chased.

Right?
```

The pattern is summarized as "One block, one question." Numbered steps come first, the rules Claude picked up follow, and a single question closes the message.

The USD 50 rule shows why the file calls corrections the most valuable part of a walkthrough. An owner who says "No, skip anything under USD 50" is voicing a business rule too obvious to them to state unprompted, and no interview would have surfaced it.

The block can be read against the skill's ten-field checklist: Task, Trigger, Frequency, Sources, Sequence, Rules, Judgment, Output, Never and Time. The five numbered steps are the Sequence. The monthly email, the commission file and the CRM are Sources. The USD 5 and USD 50 figures belong under Rules, which covers thresholds, exclusions and exceptions. The owner's own look at anything over USD 500 fits Judgment, defined as where the owner decides, not the process. Time, meaning how long the work takes by hand, does not appear in the block.